Henrik administers developer tools at a logistics company whose code lives at an address ending in `ghe.com`. The company doesn't run its own GitHub servers, so he isn't sure whether to connect Claude Tag the way a github.com customer would or the way a self-hosting customer would.

Organizations on `*.ghe.com` use GitHub Enterprise Cloud with Data Residency, and Claude Tag registers them the same way as a GitHub Enterprise Server host. Henrik should therefore take the Enterprise Server route. That setup is shared with Claude Code and is described in the Claude Code GitHub Enterprise Server guide, which covers creating and registering a GitHub App. Registering an Enterprise host with a Claude organization isn't fully self-serve, so Henrik should contact his account team if the guide leaves steps unfinished.